Deactivating a user and deleting a user are separate operations in the Zoom SCIM2 API: deactivation is PATCH (operation ID `userADSCIM2Deactivate`) and deletion is DELETE (`userSCIM2Delete`). Two more operations act on one user, namely GET to get the user (`userSCIM2Get`) and PUT to update the user (`userSCIM2Update`). The Zoom Plugin for Claude, in Anthropic's knowledge-work-plugins repository, lists all four under a single path template:

```
/scim2/Users/{userId}
```